"Call pwd; you can only read and write files in this directory." is a sample startup instruction for a Claude agent entering a fresh context window during a multi-window task. It has Claude run `pwd` and scopes its file access to that directory. A companion instruction controls the order of work by holding back new features until a basic check is finished:

```text
Manually run through a fundamental integration test before moving on to implementing new features.
```

Both are examples of being prescriptive about how Claude starts.